A commercial lawyer at an electronics maker starts most mornings hunting for new agreements scattered across her inbox, team chat and the sales system, and only then begins reading them. She wants to know whether software can do that first pass before she sits down. Spellbook, a legal AI company, builds this on Claude. Its agents draft and review contracts inside Microsoft Word and compare their terms against the market, and by the time a lawyer opens a contract the AI has often already pulled it in from email, Slack, or Salesforce, flagged the risks, and drafted the redlines (tracked proposed edits). Anthropic's case study reports that since launching in 2022 Spellbook has grown to 5,000 customers across 80 countries, from law firms to in-house legal teams at companies like LG, Dropbox, and eBay.